Local processing of a user's own video files, on a Windows PC with an NVIDIA RTX GPU, is the setup described for one video plugin in the Claude marketplace. Its listing makes the claim about running locally and names both the operating system and the type of graphics processor. That plugin, which an AI agent uses for video enhancement tasks such as upscaling and denoising, is AI Video Enhancer Studio.